An events agency receives venue quotes as PDFs and wants a comparison spreadsheet, a written summary and a slide deck for each client. Its developer has been stitching together separate converter services for every format.

Claude can do this work with the Claude API's code execution tool (type `code_execution_20260120`), which runs Python in a sandboxed container on Anthropic's infrastructure. The container comes with file processing libraries pre-installed: openpyxl, xlsxwriter, pillow, pypdf, pdfplumber, python-docx and python-pptx. It also includes the utilities tqdm, python-dateutil, pytz and sqlite3.

For the agency, pypdf or pdfplumber can read a quote inside the container, openpyxl or xlsxwriter can produce the spreadsheet, python-docx the summary, and python-pptx the deck. Venue photos can go through pillow, while python-dateutil and pytz help with dates and time zones. The container has no internet access, so other packages cannot be installed at runtime.